**Q: With raw video in the Zoom Video SDK for Linux, I only get one combined buffer and have to split out the planes myself, right?**

No. The `YUVRawDataI420` class, which handles raw YUV video in I420 format, offers both forms. For individual planes, call `GetYBuffer()`, `GetUBuffer()` and `GetVBuffer()`. For the full YUV buffer, call `GetBuffer()` together with `GetBufferLen()`. A fourth plane accessor, `GetAlphaBuffer()`, returns an optional alpha channel. The Linux API reference in the Zoom plugin for Claude (`anthropics/knowledge-work-plugins`) lists these buffer methods of the class as follows:

```cpp
virtual char* GetYBuffer() = 0;
virtual char* GetUBuffer() = 0;
virtual char* GetVBuffer() = 0;
virtual char* GetAlphaBuffer() = 0;      // Optional alpha channel
virtual char* GetBuffer() = 0;           // Full YUV buffer
virtual unsigned int GetBufferLen() = 0;
```